"We'll pick this key today and detach it if it gets in the way," says the developer of a boat dealership's internal warranty-notes tool, hovering over a dropdown in the Claude Console.

That plan doesn't work with Enterprise Frontier Safeguards (EFS), the beta feature being set up here on Claude Models on Google Cloud (Anthropic managed). A customer-managed key, meaning an encryption key that the company created itself, is attached during the steps that turn on EFS, by selecting it under **Encryption key**. The attachment is permanent. The time to read the limitations of customer-managed keys is therefore before saving the workspace's settings, or before creating the workspace if EFS is being selected at creation. A company key is optional, and a workspace without one uses an Anthropic-managed key.